**Stopping Claude from adding extra fields to JSON**

An app that expects exactly a `name` and a `date` does not want other fields turning up in the JSON. With structured outputs on the Claude API, where a request carries a JSON schema for the reply to follow, one line in the schema rules them out. The API also demands that line, so a schema needs it even when extra fields would be harmless. It is `additionalProperties`, set to false, shown here in Python:

```python
EVENT_SCHEMA = {
    "type": "object",
    "properties": {
        "name": {"type": "string"},
        "date": {"type": "string"},
    },
    "required": ["name", "date"],
    "additionalProperties": False,  # required by the API
}
```